A new project on the Claude API should prefer `claude-fable-5-2`, or `claude-mythos-5-2` if the organization is verified, over the versions one step back. Those previous versions have not gone away, though. Someone who asks specifically for "fable 5.1" can still be served by `claude-fable-5-1` (Claude Fable 5.1), and "mythos 5.1" corresponds to `claude-mythos-5-1` (Claude Mythos 5.1).